# Model IDs and access on the bedrock-mantle endpoint

Claude in Amazon Bedrock exposes the Messages API on an endpoint named `bedrock-mantle`. Every model ID there carries an `anthropic.` provider prefix. Amazon Bedrock decides access criteria one model at a time, and the models on this endpoint fall into three groups.

**Open to all Amazon Bedrock customers**

| Model | Model ID |
| --- | --- |
| Claude Fable 5.1 | `anthropic.claude-fable-5-1` |
| Claude Fable 5 | `anthropic.claude-fable-5` |
| Claude Opus 4.8 | `anthropic.claude-opus-4-8` |
| Claude Opus 4.7 | `anthropic.claude-opus-4-7` |
| Claude Sonnet 5 | `anthropic.claude-sonnet-5` |
| Claude Haiku 4.5 | `anthropic.claude-haiku-4-5` |

**Served, with criteria to check in the console.** Four models are available on `bedrock-mantle` without being marked open: Claude Opus 5.5 (`anthropic.claude-opus-5-5`), Claude Opus 5 (`anthropic.claude-opus-5`), Claude Sonnet 5.5 (`anthropic.claude-sonnet-5-5`) and Claude Haiku 5.5 (`anthropic.claude-haiku-5-5`). Their criteria appear under Amazon Bedrock model access in the AWS console.

**Active, with verification required.** Claude Mythos 5.1 (`anthropic.claude-mythos-5-1`) and Claude Mythos 5 (`anthropic.claude-mythos-5`) have limited availability, and using them requires verification.

These twelve models are not the whole Claude lineup on Amazon Bedrock. A second endpoint, `bedrock-runtime`, hosts the `InvokeModel` and `Converse` APIs, and it is the only place Bedrock serves Claude Fable 5.2 and Claude Mythos 5.2. A model family can therefore span both endpoints: Claude Fable 5.1 is open on `bedrock-mantle`, while Claude Fable 5.2 is absent from it. The AWS documentation page "Endpoint availability by models" maps each model to its endpoint.